**Q: I assumed the beta user profiles resource always attaches its own beta value and has its own shape. After upgrading the TypeScript SDK it looks like the non-beta one. What happened?**

Version 1.18.0 of the Anthropic TypeScript SDK (2026-12-07) reworked that resource. Beta user profiles stopped sending a beta value by default and took on the same fields as the generally available resource, plus `policy_attestations`. The enrollment URL method stayed.

The beta resource also gained eligibility list methods (list, retrieve and download), the `programs`, `enforcement_status` and `enforcement_actions` fields, and a filter on enforcement status when listing profiles. Three fields were removed in that release: `trust_grants`, `external_id` and `external_user_onboarded_at`.